A data analyst is writing her first Model Context Protocol (MCP) server to process spreadsheets in whichever folder she is working in. An older tutorial has the server ask the client for a list of directories, and she wonders whether to follow it.

That pattern is MCP Roots (`roots/list`), which SEP-2577, a Final MCP proposal created on 2026-04-14, deprecated. It still functions during the deprecation period, but new servers should not build on it. SEP-2577 named four more explicit ways to give a server working-directory context:

- tool parameters
- resource URIs
- server configuration
- environment variables

For her server, she could make the folder an argument of the tool that processes spreadsheets, so each call states where to work. If the folder never changes, she could set it once in the server's configuration or an environment variable.